Update Bundle Credential, the Claude Tag endpoint in Anthropic's beta organization API that changes a credential in a Bundle, requires the secret in two cases. The request must include it if the update lets the credential match requests that it did not match before. It must also include it if the update changes a setting in `auth`.

```
POST /v1/organizations/claude_tag/bundles/{bundle_id}/credentials/{credential_id}
```